**Which TRES skill handles reports, contacts or setup**

Choosing the right TRES report is the job of `tres-report-advisor`, and analyzing a report's XLSX export is done by `tres-report-analyzer`. Unidentified counterparties go out to XLSX through `tres-export-3rd-party-contacts`, while contacts come in from CSV or XLSX through `tres-import-contacts`. Full entity onboarding, which orchestrates sub-skills, is `tres-onboarding`; wallets are onboarded with `tres-wallets-upload`; org and platform settings use `tres-settings-management`; and header naming in bulk transaction CSVs is validated by `tres-upload-tx-header-validation`. These skills of the TRES Finance plugin for Claude Code are catalogued in the known-skills table of `tres-request-skill-update`.